**Q: I'm running Claude Managed Agents through Amazon Bedrock. What's the route for pulling the history of one particular thread in a session?**

Call the List Session Thread Events endpoint, which is a GET request:

```
GET /anthropic/v1/sessions/{session_id}/threads/{thread_id}/events
```

The scope is a single thread. You name the session first, then the thread inside it, and the response contains that thread's events. Note that the Bedrock path starts with `/anthropic/v1/`, so include that prefix when you build the URL. The endpoint sits in the beta part of the Claude API, and the reference example sends the header `anthropic-beta: managed-agents-2026-04-01` with the request. Results come back in a `data` array, with a `next_page` cursor when more events remain.